**Q: How does the Daily brief agent reach Slack and GitHub, and what does it see of the Slack token?**

The two services take different paths in the Daily brief quickstart for Claude Managed Agents. Slack is called from the sandbox shell with `curl`. The bot token is stored as a credential in the deployment's vault, so the agent sees only a placeholder in `$SLACK_BOT_TOKEN`. The real token is substituted at egress, as the request leaves the sandbox, and only on requests to `slack.com`. GitHub is not called that way: the agent goes through GitHub's MCP server, using the read-only GitHub token that is kept in the same vault as the Slack credential.